At a real estate brokerage, agents come and go often. The operations developer builds a history page of who asked for more Claude usage, then notices that an entry seen last month for a departed agent has vanished.

This is how the Spend Limits API behaves for Claude Enterprise organizations, the only ones it serves. `GET /v1/organizations/spend_limit_increase_requests` leaves out any request whose requester is no longer a member. What remains is ordered most recent first, so the page needs no sorting to show the newest at the top.

Two filters narrow the list: `status[]` accepts `pending`, `approved`, or `denied`, and `actor_ids[]` selects requesters. Repeat the bracketed name once per value:

```text
status[]=approved&status[]=denied
```

Call the endpoint with an Enterprise Admin API key that has `read:spend_limits`. Changing a filter while reusing an old page cursor returns a 400.